App Attest access tokens are the credentials Anthropic issues to devices running an app that uses `.appAttest` in the beta Claude for Foundation Models Swift package. Each is scoped to your workspace, expires after 1 hour, and permits only two operations: sending messages and counting tokens. A token holds no end-user identity, because App Attest identifies the app and not the person using it. Any per-user logic belongs in the app.